**Must I know Candid's classification terms before searching through Claude?**

*Experienced prospect researcher here. Do I need to supply the exact Philanthropy Classification System terms in my prompt when I use the Candid connector?*

You can skip that step. The Philanthropy Classification System is Candid's taxonomy, and the Candid connector uses AI to identify the relevant terms from it based on how you describe the work.

Take the request "Find nonprofits working on food access in Seattle that are highly transparent." Claude identifies the geographic area and the fitting taxonomy terms. It then filters by location, subject, and transparency seals, the four levels from Bronze to Platinum that reflect how comprehensive an organization's information is. The connector is in beta and is available to paid Claude plan users.